"Meeting URLs vs Meeting SDK Joining" is a concept page in the REST API skill of the Zoom plugin, a partner-built Claude plugin kept in Anthropic's knowledge-work-plugins GitHub repository. The page takes up a pattern of confusion seen on forums, which it illustrates with three questions: "How do I generate a Zoom meeting URL server-side?", "How do I join a meeting via API?" and "Can I use `join_url` with Meeting SDK?" It answers them by separating what the Zoom REST API returns from what the Meeting SDK uses.